Suppose a coordinator asks for a skill at `latest` while one of its subagents names that skill's newest version by number. On self-hosted Claude Managed Agents releases later than 0.17.0, the session fails to start, because the skill version has to be written the same way by the coordinator and its subagents. Settle on a single value, update the subagents to use it, and make the coordinator reference those updated subagents.